Latency graphs for a surf forecast narrator jump around, and the developer has been guessing from response times which part of the world handled each Claude call.

Guessing is unnecessary for the setting that matters here. A Claude Messages API response reports where inference ran in the `inference_geo` field of its `usage` object, beside the token counts:

```json
{
  "usage": {
    "input_tokens": 25,
    "output_tokens": 150,
    "inference_geo": "us"
  }
}
```

This example shows a request served with the `"us"` geo, meaning US-based infrastructure. With the Python SDK, the value is `response.usage.inference_geo`, where `response` is the result of `client.messages.create`:

```python
print(f"Inference geo: {response.usage.inference_geo}")
```

Recording that value next to each timing replaces the guess with what the API reported. The field shares its name with the `inference_geo` request parameter, which Claude 4.6 and later models support for choosing `"global"` or `"us"`.